To make the Claude Code extension for VS Code work with an API key from your shell, VS Code has to inherit the environment variable, and the key has to be approved first. Three steps do this: install the standalone Claude Code CLI, start `claude` in that shell and approve the key, then quit VS Code and reopen it from the same shell.

```bash
code .
```

The variable in question is `ANTHROPIC_API_KEY`. If the chat panel prompts for sign-in and you don't need the key, logging in with your Claude account also resolves the prompt.